**Ran my deploy script twice against the same agent in Claude Managed Agents, and the version number stayed at 4 the second time. Did the second call fail?**

Most likely it succeeded and had nothing to change. In Claude Managed Agents, an update (`POST /v1/agents/{id}`) creates a new version only when it changes the agent. If the request leaves the agent exactly as it was, the API returns the current version, which in your case is 4.

Versions are sequential integers. Numbering starts at 1 and goes up by one with each update that alters the agent, and each version is immutable once created. When your script next sends a real change, such as a revised system prompt, the response will carry version 5.